**Local session transcripts: origin, duration, and gap**

Local session transcripts are Compliance API records of sessions on users' own machines.

- **Origin:** They come from apps such as Cowork and Claude Code.
- **Duration:** They are stored for 6 years by default, or for the organization's finite custom conversation retention period if one is set in claude.ai.
- **Gap:** The Compliance API does not capture local sessions for which zero data retention (ZDR) is in effect.